**Paying with Link in Claude Duet**

Link, Stripe's digital wallet, pays for a Claude Duet purchase in four steps:

1. Ask Claude Duet for what you need, like "Reorder ink for the office printer."
2. Claude Duet finds the item and asks you to approve the purchase.
3. Create or sign in to your Link account in the Link mobile app or at app.link.com, then approve your Spend Request.
4. Claude Duet pays with a one-time card scoped to the merchant and amount.

Claude Duet is a research preview for Pro and Max plans in the US, and a US payment method is required.